**Won't computer use fall apart below 1080p? Budget is tight, but I've been afraid to shrink the images going to Claude Opus 4.8.**

Smaller images hold up well. For particularly cost-sensitive computer use workloads on Claude Opus 4.8, 720p and 1366×768 are lower-cost options with strong performance. Internal testing points to 1080p as a good balance of performance and cost, but it is not a minimum.

Test on your own tasks before committing, since the ideal settings depend on the use case. You could, for example, run the same workflows at 1080p, 720p, and 1366×768 and compare the results. Experimenting with the effort parameter, which trades capability for faster speed and lower cost, can also help tune the model's behavior.